The `image_input` capability is how the Claude Models API reports vision support for a model. Its `supported` flag holds the answer, and the full path in the Anthropic Python SDK is `m.capabilities.image_input.supported` for a model object `m`. Since `m.capabilities` can be `None`, the code confirms that it is present before following the path.

```python
m = client.models.retrieve("claude-opus-4-8")  # client: Python SDK client
if caps := m.capabilities:
    print(caps.image_input.supported)
```